**Decision guide: when a Fusion call goes wrong**

The Claude for Manufacturing plugin reaches Fusion through a connector that runs scripts. Its CAD adapter reference describes failures observed on the live connector, and they divide into those fixed in the script and those that need a person at the desktop.

**A write took effect twice.** Check the bottom of the script. The tool calls `run()` itself, so a script that defines `run(context)` and also calls it executes twice. Remove the call and keep the definition, since top-level code fails.

**A value never came back.** Return values are discarded. Send the value through `print()`, the only output channel.

**The call ended in a 60-second device timeout.** According to the reference, this means the call was not delivered, rather than that it ran without reporting. Keep calls under about 25 seconds, break long work into several calls, and poll toolpath generation across calls.

**The wrapper crashed.** It does so when the active product is CAM. Prevention lies in the script: make every call with the Design workspace active and switch to Manufacture inside the script. Recovery lies with the user, because workspace sync stays lost until a person clicks a workspace tab, and the reference says to ask for that click.

**Geometry nobody requested appeared on a write, or read-only calls fail with "cannot modify."** These symptoms point to the Fusion add-in retaining an earlier script and appending it to every later call, which can continue until Fusion restarts. No script can repair this. The reference tells Claude to stop and ask the user to restart Fusion.